**Q: what does `needs confirmation` mean on an MCP SDK issue?**

It means that it is unclear whether the issue is still relevant. `needs confirmation` is one of the five status labels that Model Context Protocol (MCP) SDK repositories must use under the SDK tier rules, and an issue carries one status label from that set.

Take care not to confuse it with `needs repro`. That label says the report has too little information to reproduce the problem, whereas `needs confirmation` raises a different doubt: whether the issue still applies at all. The remaining three status labels are `ready for work`, `good first issue` and `help wanted`. All five names are written exactly the same way in every MCP SDK repository.